**Q: Why does the Agent Approval Check example use `pull_request_target` and `issue_comment` but not `pull_request_review`?**

The choice protects the check from tampering. Agent Approval Check, in anthropics/claude-code-action, gates agent-authored PRs on human approvals. `pull_request_target` and `issue_comment` run the workflow file from the base/default branch, so the PR under review cannot edit the check. `pull_request_review` runs from the merge ref and lacks that property, so the example workflow omits it.

This tamper-resistance assumes the workflow file itself is protected. Anyone who can push workflow changes to the default branch can spoof any required status check, including this one, so protect `.github/workflows/` with branch protection or CODEOWNERS.